The proposal-builder skill in the Claude Small Business plugin turns notes, photos or an RFP (request for proposal) into a priced proposal. It then sends the proposal for signature, but only once the user approves. Canva, Docusign, Gmail, Google Drive and Intuit QuickBooks are among its default tools. Adding the plugin takes a Pro, Max, Ultra, Team or Enterprise plan.